# Questions about reconciling Managed Agents cost figures

These answers concern Claude Managed Agents (beta). List cost means a session's consumption priced at public list rates: model tokens at each served model's list price, web searches at $10 per 1,000, and session running time at $0.08 per hour.

**I added up `list_cost` for every thread and it doesn't match the session. Is something missing?**
A mismatch is expected, for two reasons. The `usage` object on a thread retrieval response, which has its own `list_cost` and `active_seconds`, excludes the session's running-time cost. Each thread's figures are also rounded independently.

**Which number does the budget check?**
The session's list cost. A sum of thread figures is not what the cap is enforced against.

**My agent fetched web pages, yet `web_fetch_requests` is `0`. Why?**
That counter sits in the `server_tool_use` part of the `session.usage` event, a snapshot of cumulative usage and list cost. Web fetch requests carry no per-request charge and are not metered, so the field reads `0`.

**Do web searches behave the same way?**
No. `web_search_requests`, in the same `server_tool_use` counts, is priced into list cost request by request.

**When can I count on getting a usage snapshot?**
Each time the session is about to go idle. The `session.usage` event comes immediately ahead of the idle event no matter what the stop reason is, so a session pausing at `budget_reached` always delivers one first.

**Does list cost equal my bill?**
Not necessarily. List cost ignores negotiated discounts, so an organization that has them reaches the cap when the list-price total does, and billed spend might be lower.